**Webhook events for storage failure and recovery (Go SDK)**

A Go service that needs to react when external storage fails, and again when it recovers, has webhook events for both cases. Those events were introduced on 2026-11-23, together with the External Storage resource in the beta of the Admin API. The Anthropic Go SDK delivered both changes in version 2.14.0.